Wiping every memory file permanently removes the patterns that Claude has saved with its memory tool, so a production application should weigh that step carefully. The suggested alternatives are deleting selectively or keeping memory in project-specific directories. A demo has a different need: running it several times should show consistent results, which requires a clean slate. For that reason the Claude Cookbook memory notebook, written in Python, resets its `MemoryToolHandler` with `clear_all_memory()`:

```python
memory = MemoryToolHandler(base_path="./demo_memory")

print("🧹 Clearing previous memories...")
memory.clear_all_memory()
```